Priya runs engineering at a logistics startup, and her team pastes proprietary routing code into prompts sent through the Anthropic API. A board member asked her whether that code could end up teaching a future model.

For Anthropic's commercial offerings, including the Anthropic API, Console, and Claude for Work on the Team and Enterprise plans, Anthropic does not use chats or coding sessions to train its models unless the customer chooses to participate in the Development Partner Program. If her company stays out of that program, ordinary API traffic is not used for training. Two separate routes still exist: materials that someone explicitly reports to Anthropic, for example with the thumbs up/down feedback mechanisms, and materials covered by an explicit opt-in to training may be used. Priya can give the board that answer and remind her engineers that submitting feedback counts as reporting.